**Q: I looked up an old MCP task and got "Task not found". It definitely existed, so shouldn't the server have said it expired? Looks like a bug.**

That response is compliant. SEP-1686, the Tasks proposal for the Model Context Protocol (created 2025-10-20), does not oblige receivers, the side that runs tasks, to retain task metadata indefinitely. A receiver may report the expiry:

```json
{
  "jsonrpc": "2.0",
  "id": 71,
  "error": {
    "code": -32602,
    "message": "Failed to retrieve task: Task has expired"
  }
}
```

If it has purged the expired task, it may instead answer "Failed to retrieve task: Task not found", also with `-32602`. A not-found error therefore doesn't prove the task never existed. This is the experimental design recorded for the `2025-11-25` specification.